A construction-planning app was prototyped on the first-party Claude API, where its largest Messages requests, around 60 MB, went through. The company now plans to move to a cloud platform and assumes the payloads can stay as they are.

They can't, because the cloud platforms accept smaller requests than the first-party Claude API's 128 MB for Messages:

- Amazon Bedrock (partner-operated) limits requests to 20 MB.
- Claude Models on Google Cloud (Google managed), also partner-operated, limits requests to 30 MB.
- Claude Platform on AWS, Claude Models on Google Cloud (Anthropic managed), and Microsoft Foundry support Messages and Token Counting requests of up to 32 MB.

A 60 MB request is above all three figures. The team either shrinks each request to fit its chosen platform's limit or keeps these large calls on the first-party Claude API. Each platform's own documentation has the current values.